Before a weekend coding workshop, Kenji is writing setup instructions for attendees who will use Claude Code on an Elixir exercise. Their machines are set up in different ways, and he needs to tell them what must be in place for Claude Code's Elixir language support to work.

For the Elixir LS plugin, the prerequisites are that Elixir and Erlang must be installed. ElixirLS, the language server that the plugin integrates with Claude Code, can be installed in any of three ways. Attendees who use Homebrew can run:

```
brew install elixir-ls
```

Those who use Nix can install it that way, and anyone else can build ElixirLS from source. Kenji's handout therefore lists Elixir and Erlang first, followed by the three routes for ElixirLS.